A single, explainable view that gathers clinical events, messages, new results, incomplete care plan items, open care gaps and outside records is something many primary care clinicians build with custom prompts. Clinicians also reported quick summaries of focused condition management, recent visits, abnormal results and even conditions that are suspected but undocumented, which in their words helps "cut through the overload of EHR data" (EHR meaning electronic health record). The tool they were describing is Elation Health's Clinical Insights, powered by Claude Haiku 4.5.